**Memo to an engineering manager: what an advisor reminder buys and what it costs**

You asked whether all of our agents should prompt their models to seek advice early. The short answer is that it depends on which model does the work.

*Background.* The advisor tool, in beta on the Claude Messages API under `advisor-tool-2026-03-01`, pairs a lower-cost executor model with a higher-intelligence advisor model. The reminder, or nudge, is an extra user message that our loop would send when the executor has not yet consulted the advisor.

*Benefit, by executor, in Anthropic's testing:*

- **Claude Haiku 4.5** gained roughly 7 percentage points in task pass rate. At turn 2, the reminder led 98 percent of nudged attempts to call the advisor immediately.
- **Sonnet** showed no measurable change in pass rate. Using the reminder there requires timing it from our own data on when the first advisor call happens.
- **Opus** did slightly worse, so our Opus agents should not receive it.

*Cost.* More advisor calls follow from the reminder, and advisor calls are billed at the advisor model's rates. Some would be wasted, because a trivially simple task can be pushed into a consult that it never needed. We can limit this by sending the reminder later, or by sending it only when a task-complexity signal that we already compute flags the task.

*One reassuring result.* An executor that consults often is not automatically harmed. On a browse workload with a baseline call rate of 86 percent, the turn-2 reminder raised advisor use at no cost to task performance.

*Recommendation.* Trial the reminder on the Claude Haiku 4.5 agent with a complexity gate, measure call timing on the Sonnet agent first, and leave the Opus agent unchanged.